**`skipMcpDiscovery` (TypeScript Agent SDK)**

`skipMcpDiscovery` is an optional boolean on `SdkPluginConfig`, the object that loads a local plugin. When it is `true`, the SDK loads the plugin's skills, hooks, agents and commands but does not read its `.mcp.json` or its manifest `mcpServers`. Set it when the application owns the plugin's MCP connections.

```typescript
plugins: [
  { type: "local", path: "./my-plugin", skipMcpDiscovery: true }
];
```